**`httpx2` version numbers**

`httpx2`, the fork of `httpx` used by version 1.x of the `anthropic` Python SDK for the Claude API, has its own version line, which starts at 2.0. A project that declares it writes:

```
httpx2>=2.0
```

The alternative is to match the version that `anthropic` resolved; `pip index versions httpx2` lists the published versions. A specifier carried over from the old `httpx` pin, such as `>=0.27`, should never be used, because it refers to the numbering of a different package.